**Worked example: recruiting interviewees for an expense-reporting idea**

This hypothetical case applies the customer discovery advice in Anthropic's guide "The Founder's Playbook: Building an AI-Native Startup." A founder believes that finance managers at mid-market companies spend four-plus hours a week reconciling expense submissions, and she wants to interview both finance managers and CFOs.

**Two personas, two question sets.** Her hypothesis involves more than one persona, meaning more than one type of person affected by the problem. The guide says Claude can design a different question set for each, so she asks for one set for finance managers and another for CFOs. The two roles have different relationships to the same problem, and a single interview framework would flatten the distinction.

**The request to Claude Cowork.** Cowork is the Claude workspace for time-consuming knowledge work that ends in a document, deck or spreadsheet. Following the guide's outreach exercise, she gives it her validated interview target profile, which covers job titles, company types and seniority levels. She asks it to:

- build a prospect list,
- draft a personalized outreach sequence, and
- set up a tracking sheet with columns for outreach status, follow-up cadence and interview completion.

**What she can expect.** According to the guide, Cowork can use that profile to research and compile a structured prospect list enriched with LinkedIn profiles and verified contact information. It then drafts personalized emails at scale and tailors each to the recipient's role and context.

**Division of labor.** She lets Cowork run the coordination and spends her own time preparing for the conversations.